The following command lists what still runs from `/usr/libexec/claude-desktop-ssh`, the folder that holds the preinstalled remote server and Claude Code for Claude Desktop SSH remote sessions on a Linux host:

```bash
ls -l /proc/[0-9]*/exe 2>/dev/null | grep /usr/libexec/claude-desktop-ssh/
```

Run it as root, on the host itself and not on a user's device. Administrators use it before removing old versions of the two programs, because old files must stay while anything runs from them. Removal also waits until every device has updated.